**Defensive security tools whose users can't steer the model**

Suppose a vendor builds a tool on Claude that customers use for defensive security work, and the tool neither lets them direct the model nor shows them its raw output. Such an offering can be submitted to Anthropic for external use approval under two conditions: applications are accepted for the Defense Access tier, and data retention has to be turned on. The Cyber Verification Program (CVP) name for this category is constrained product.